Exploratory Analyses, Section 9.4.9 in Anthropic's clinical-trial-protocol skill (anthropics/healthcare repository), has six components. They are exploratory endpoints; correlations between biomarkers and efficacy endpoints (Pearson or Spearman, with scatter plots); post-hoc subgroup analyses clearly labeled as post-hoc; responder analyses; dose-response analyses for efficacy and safety if there are multiple dose levels; and longitudinal analyses using mixed models for repeated measures or growth curves. Their purpose is to generate hypotheses for future studies. They are not powered or adjusted for multiplicity, and results are interpreted with caution given the risk of false positives.